**Choosing an effort level for a full document rewrite**

For a single request that asks Claude Fable 5.1 to produce something long, such as a complete rewrite of a large document, the top effort levels should be justified by evidence. Use `xhigh` or `max` only after measuring a quality gain, since at those settings the deliverable might be drafted in thinking and repeated in the reply. Without such a measurement, the simplest choice is the recommended starting point, `high` effort.